**Q: This is a beta endpoint, so I have to send the `anthropic-beta` header when listing plugin marketplaces, right?**

You don't have to. List Plugin Marketplaces in the Claude Plugins API accepts `anthropic-beta: ce-plugins-2026-09-01` but doesn't require it. The condition is that a request without the beta header must send `anthropic-version`. This call takes that route, with a version header and no beta header:

```bash
curl https://api.anthropic.com/v1/organizations/plugin_marketplaces \
    -H 'anthropic-version: 2026-10-21' \
    -H "Authorization: Bearer $ANTHROPIC_API_KEY"
```

If you drop the beta header, keep the `anthropic-version: 2026-10-21` line. The endpoint serves Claude Enterprise organizations only. It is unavailable to Claude Platform (Claude Console) organizations and to organizations with HIPAA readiness enabled.